**Can someone show me working Python for sending a local PDF to Claude with citations turned on?**

Read the file's bytes, base64-encode them, and decode the result to a string. Then pass that string to the Claude Messages API in a `document` block with a `base64` source. With the Anthropic Python SDK:

```python
import base64
import pathlib

import anthropic

client = anthropic.Anthropic()

pdf_base64 = base64.standard_b64encode(
    pathlib.Path("/path/to/document.pdf").read_bytes()
).decode()

response = client.messages.create(
    model="claude-opus-5-6",
    max_tokens=1024,
    messages=[
        {
            "role": "user",
            "content": [
                {
                    "type": "document",
                    "source": {
                        "type": "base64",
                        "media_type": "application/pdf",
                        "data": pdf_base64,
                    },
                    "citations": {"enabled": True},
                },
                {"type": "text", "text": "Summarize this document."},
            ],
        }
    ],
)
print(response)
```

The `media_type` is `application/pdf`, and `"citations": {"enabled": True}` sits on the document block beside `source`. Your question goes in a `text` block that follows the document in the same user message.